Overnight, with nobody in the building, a theatre's costume-inventory agent asked to use a tool just as the PHP server lost its connection. The script came back, marked old events as seen, and waited for progress that never arrived. In Claude Managed Agents, a tool call with permission `ask` is paused until your code decides. After reconnecting, search the listed history for an `ask` call that has neither a confirmation nor a result. That call is still paused and needs an allow or deny, like one on the live stream. This run is unattended, so the answer is deny. With PHP SDK 1.0.0+ (beta namespace), for an `agent.tool_use` or `agent.mcp_tool_use` event:

```php
use Anthropic\Beta\Sessions\Events\ManagedAgentsUserToolConfirmationEventParams;

// $event is the unanswered ask found in the history
$client->beta->sessions->events->send(
    $session->id,
    events: [
        ManagedAgentsUserToolConfirmationEventParams::with(
            result: 'deny',
            toolUseID: $event->id,
        ),
    ],
);
```